While wiring a university's log collector to Claude Enterprise, a systems programmer signs in to claude.ai and cannot find the **API** page under **Organization settings**. A colleague can see the page, but the key creation form offers no compliance scopes.

Both symptoms block creation of a Compliance Access Key, the credential used to call the Compliance API, and both trace back to one of two causes.

The first is role: the signed-in account may not be allowed to create these keys. The organization's primary owner or an organization owner can, so try again as one of them.

The second is that the Compliance API has not been enabled for the organization. For Claude Enterprise, the primary owner enables it on the API settings page in claude.ai. When the parent organization is enrolled in Centralized Management, a parent organization owner does it at admin.claude.com instead.